**`claude plugin eval` refuses to run and complains about my git version. What does it need?**

It needs git 2.31 or later. Claude Code 2.1.283 changed `claude plugin eval` to enforce that minimum whenever git is installed. If the git on your machine is older, the run is refused, and the message names the version. The requirement is tied to git being installed, so the refusal concerns an outdated git that is present. Update to 2.31 or newer and run the command again.